**Q: Is there a dedicated "create subagent" call in the Python SDK? I assumed specialists were a different object from agents.**

In the Claude Cookbook multiagent recipe, a specialist subagent is a full Claude Managed Agents agent, created with `client.beta.agents.create`, the same method that creates the coordinator agent leading the team. The recipe wraps the call in a helper and keeps the `id` of the returned agent:

```python
BETAS = ["managed-agents-2026-04-01"]

def make_agent(name, description, system, tools):
    a = client.beta.agents.create(
        name=name,
        description=description,
        model=MODEL,
        system=system,
        tools=tools,
        betas=BETAS,
    )
    print(f"{name}: {a.id}")
    return a.id
```

Here `client` is `anthropic.Anthropic()` and `MODEL` defaults to `claude-opus-5`. The helper runs three times, for `prospect_researcher`, `case_study_picker` and `pricing_modeler`. The `betas` argument carries the Managed Agents beta identifier.